**The Python examples for the Claude Admin API call `anthropic.Anthropic()` with no arguments. Where do the credentials come from?**

They come from environment variables. The default client reads an Admin API key from `ANTHROPIC_API_KEY`, or an access token from `ANTHROPIC_AUTH_TOKEN`.

The two aren't equal in priority. As long as `ANTHROPIC_API_KEY` is set, the SDK and the `ant` CLI use the key and ignore the token. Clear the key variable before any admin work that depends on a token with the `org:admin` scope:

```bash
unset ANTHROPIC_API_KEY
```

With the key variable cleared and the token exported in that shell, this client authenticates with the token:

```python
client = anthropic.Anthropic()

organization = client.organization.retrieve()
```